A senior reviewer finds a revenue forecast in a draft note that differs from the one he saw on Monday, and nothing in the draft says where or when it was taken. The `earnings-preview` skill in Anthropic's anthropics/financial-services repository has a rule against this gap. Its notes for Claude read: "Consensus estimates change — always note the source and date of estimates". A dated, attributed figure lets the reviewer tell whether the number has moved.

The skill adds a second caution about which expectation to measure against. It says that "whisper numbers" from buy-side surveys are often more relevant than published consensus. The wording is "often", so the claim is not that they always matter more. The skill's catalyst checklist, which lists what will determine the stock's reaction, accordingly allows a metric to be compared with either consensus or the whisper number.